**Allow with review versus Allow in Claude Tag**

**Allow with review** and **Allow** are choices on the prompt Claude Tag shows before using a member's personal connectors, the tools on their claude.ai account, in a Slack channel. **Allow with review** makes Claude hold every result for the member to approve before it posts. **Allow** holds only results flagged by a check for private or sensitive content and posts the rest directly. After the member approves a held result, Claude posts it in the thread where the member asked.